**Q: If the vendor behind an MCP server ships a new tool next month, does my Claude Managed Agents agent suddenly have it?**

With the defaults, an MCP toolset in Claude Managed Agents (beta) enables every tool the server exposes. To keep later additions off, set the toolset's `default_config.enabled` to `false` (`defaultConfig.enabled` in Java and PHP, `DefaultConfig.Enabled` in C# and Go) and enable the tools you want by name. While you are there, remove any MCP server the agent doesn't use.

Custom tools deserve the same trimming, but the responsibility sits elsewhere, since your application is what runs them. Validate the input of every call in your application code, and limit what each custom tool can touch.